**Section list for the fto-triage memo?**

The memo template of the `fto-triage` skill, a freedom-to-operate first look in the ip-legal plugin of Anthropic's claude-for-legal repository, has nine sections in this order:

```markdown
## Subject
## Search scope
## Patents identified
## Claim charts — first pass
## Open questions
## Signals (not confirmed patents)
## Recommended next steps
## Willfulness note
## Citation verification
```

They come after the title, the not-an-opinion disclaimer and the GREEN / YELLOW / RED triage result. The "Signals" section holds items such as competitor filings or litigation in the technology space, each treated as a reason to search harder rather than as an identified patent.